**Steady state for a Claude rollout**

*Everyone at our company has Claude access. That means the rollout is done, right?*

Access isn't the marker of steady state. Look for three signs instead. Every major department has a plugin (a package of skills and connectors) that someone owns, plus an active champion driving adoption among peers. New skills, the instructions that tell Claude how to do specific tasks, are entering the library faster from champions than from the program team. And quarterly ROI reporting is running on business value rather than time saved alone. These signs belong to Phase 3 of the rollout, Scale and Monitor.